Three school districts license the same timetable-building agents, and each one hosts them on a different cloud. The vendor's engineer wants one table that says what to configure and which credential to ask each district for.

On a self-hosted Claude Managed Agents server, the `inference.provider` setting decides where model calls go. It accepts five values, and each comes with its own kind of credential:

| Value | Destination | Credential |
| --- | --- | --- |
| `anthropic` (default) | The Claude API | `ANTHROPIC_API_KEY` |
| `bedrock` | Amazon Bedrock | Your AWS credential |
| `vertex` | Claude Models on Google Cloud (Google managed) | Google Application Default Credentials |
| `foundry` | Microsoft Foundry | A Foundry API key, or Microsoft Entra ID |
| `gateway` | A model gateway that you run | A key or token that the gateway accepts |

The district that wants Amazon Bedrock sets `bedrock`, the Google Cloud one sets `vertex`, and the Microsoft Foundry one sets `foundry`. A server left at the default calls the Claude API.